**Q: Email-agent demo, UI state design: who reads, who writes?**

In the architecture laid out by the UI State and Components Specification (email-agent demo, anthropics/claude-agent-sdk-demos), UI state is persistent application data held in a database, and access flows in two directions.

On the read side are the components in the user interface, such as a chart, a table or a timeline. They read UI state from the database and display it.

On the write side there are three writers. Actions update state, listeners update state, and component lifecycle code writes to it too. Components therefore appear on both sides: the rendered UI reads, and lifecycle code writes.